`permission_mode` is an attribute on the `tool_decision` event that Claude Code exports through OpenTelemetry. It shows which permission mode each tool call was checked in, and that coverage includes calls that subagents make. For a detection rule on this signal, query `permission_mode` together with `session.id`, the standard attribute that identifies the session.